Diligence, in the Claude Academy course AI Fluency for K-12 Educators, means verifying, attributing and owning the final product of work done with AI. In practice the educator does three things: checks the AI's output against what they already know, is transparent about the role AI played, and stands behind the result. Diligence applies to what comes back from AI and is paired with Delegation, the upfront decision about what to hand off, in the Delegation-Diligence loop.